**Q: I saw the webinar "Building Products on Claude Opus 4.7" mentioned somewhere. It's all about coding tools, right?**

Only in part. The on-demand webinar "Building Products on Claude Opus 4.7 — A Customer Success Story with Solve Intelligence and Blitzy" spans two domains. One is the full software development lifecycle, so software work is covered, but the other is intellectual property. Anthropic describes both as frontier domains. The session gives an inside look at how the two featured companies, Solve Intelligence and Blitzy, use Claude to power AI experiences in their products across these two areas, with their founders and product leaders speaking next to a member of Anthropic's team.